Ownership is what defines this kind of webhook endpoint in the Claude API: the organization holds it, and no individual workspace does. An endpoint owned this way is called an organization webhook endpoint, and the API describes it with a `BetaOrganizationWebhookEndpoint` object. The feature is a beta that Anthropic turns on per organization, and organizations with HIPAA readiness enabled do not have it.